Finance wants a dashboard that shows how much each clinic-scheduling bot spends on Claude, and the developer intends to pull the numbers from Anthropic's endpoints. The same roadmap has a model picker filled automatically from a list of available models, and a hosted agent that connects to remote MCP servers.

All of the bots run on Claude Models on Google Cloud (Google managed), which Google operates as part of Agent Platform, so the roadmap needs checking against what that offering omits. Five API endpoints are unsupported: the Usage and Cost API, the Models API, the Message Batches API, the Admin API, and the Compliance API. On the agent side, Claude Managed Agents, the MCP connector, Agent Skills, and programmatic tool calling are all unsupported too. The Messages API and tool use are available, and Google Cloud is the party that invoices the usage.